Does a project that uses Claude through a cloud platform start by clicking **Create key** at `platform.claude.com/keys/api-keys`? It does not. That project authenticates by following the steps of the cloud platform it runs through. The Claude Console steps serve a different route, the Claude API, and what they produce is a Developer API key, the secret that code uses to call Claude.